A solo in-house counsel installed a contracts plugin this morning, skipped setup and now has a cleaning company's services agreement to review. She wants to know what happens with nothing configured. In Anthropic's commercial-legal plugin (repository anthropics/claude-for-legal), the vendor-agreement-review skill depends on a practice profile, a CLAUDE.md file holding the team's playbook positions, escalation rules and house style. If that file is missing or still has placeholders, the skill tells Claude to say so and offer two choices. She can run `/commercial-legal:cold-start-interview`, which the skill describes as taking 2 minutes, and then get a review tailored to her playbook. Or she can say "provisional" and receive a review against generic defaults, with every output tagged `[PROVISIONAL — configure your profile for tailored output]`, which lets her see what the review does before committing.